Updating an agent is how you change its permission policies after creation in Claude Managed Agents (beta), but the update does not reach sessions that are already running. Each running session keeps the toolset configuration that it was created with, and only sessions created after the update use the new policies. When an existing session needs different policies, update that session's tools.